**How does Android-MCP actually reach the buttons and fields on a phone?**

It uses two mechanisms: ADB, which stands for Android Debug Bridge, and the Android Accessibility API. The Claude marketplace listing for Android-MCP, an MCP server that bridges AI agents and Android devices, calls this feature "Native Android Integration" and describes it as interacting with UI elements through those two routes. ADB also appears among the server's minimum requirements, where the listing says that it must be installed and that the device must be connected and authorized. The listing adds that agents work this way without relying on traditional computer-vision pipelines.